A stadium concessions company prototypes on the Claude API but plans to run production on Claude Platform on AWS. Its product forecasts snack demand with Messages API requests and reorders stock through Managed Agents sessions. The developer fears that production will be harder to debug than the prototype, with one of the two workloads going dark.

OpenTelemetry coverage is the same on both platforms. Claude Platform on AWS, like the Claude API, has tracing available for Managed Agents and for the Messages API, on all models. OpenTelemetry is a vendor-neutral standard in which a trace records a request and each span is one step, such as a model request or a tool use.

The match applies to Claude Platform on AWS specifically. Amazon Bedrock and Amazon Bedrock (bedrock-runtime) list OpenTelemetry for the Messages API only, so the reordering agent's sessions have no listed tracing support there.